`user.interrupt` aimed at a child thread has a side effect on the primary thread of a Claude Managed Agents (beta) session. A child normally reports to the primary thread's agent when its turn ends, but an interrupted child sends no such report. While the primary agent is waiting on that child, it begins no new turn until other input arrives, for example another thread's report or a `user.message`.